**Auto mode requirements in Claude Code: plan, provider, model**

Auto mode, the Claude Code permission mode where a classifier reviews actions in place of routine prompts, is available on all plans and all providers. The model must be Claude Opus 4.6 or later, Sonnet 4.6 or later, Haiku 5.5, or a Fable model. On Amazon Bedrock, Google Cloud's Agent Platform, Microsoft Foundry, and Claude apps gateway sessions, three models each need a minimum Claude Code version: v2.1.328 for Opus 4.6 and Sonnet 4.6, and v2.1.293 for Haiku 5.5. Team and Enterprise administrators can turn auto mode off.